**Q: I've already built basic function calling elsewhere. How deep does the tool material go in Claude Academy's Vertex AI course?**

The "Tool use with Claude" module of "Claude with Google Cloud's Vertex AI" goes well past a single call. Its early lessons teach the mechanics: tool functions, tool schemas, handling message blocks and sending tool results. Next come multi-turn conversations with tools, implementing multiple turns and using multiple tools. The later lessons are probably the most relevant for someone with your background, since they take up the batch tool, tools for structured data, the text edit tool and the web search tool. A quiz on tool use with Claude ends the module.